**Troubleshooting competitive battlecards made with Claude**

Battlecards are sales references for competing against a specific rival. These entries cover four problems you might meet when Claude builds them.

**The cards contain nothing from competitor websites or reviews.**
Confirm that Web Search is turned on, because Claude needs it for that research. If you can't find a toggle, you may have the new Claude experience, where there is none and Claude searches the web whenever that helps.

**The intelligence feels thin.**
Add sources. Connect your CRM for sales data, Google Drive for competitive research documents and Slack for team discussions about competitor challenges. Claude looks for patterns across all three, which yields richer cards with more context. Suppose your Slack #sales channel talks about a competitor's implementation delays and your CRM notes back that up. Claude will then emphasize that vulnerability.

**The design doesn't look like your brand.**
Give Claude something to match. A screenshot of your website or of your sales materials lets it adopt your colors and fonts.

**A card quotes a competitor's price and you aren't sure it is right.**
Verify it before anyone else sees the card. Claude excels at finding patterns in deal notes and synthesizing across competitors, but three kinds of specifics always call for a double-check: competitor pricing, feature launch dates and customer names. Instruct Claude to include citations and reference links so that these details are easy to confirm.